Yuki administers Claude Code for a hardware company and worries that engineers will loosen the sandbox, the isolation around Claude's shell commands, from their personal settings when it gets in the way. Several keys could weaken it if switched on. Setting each to `false` in managed settings means an engineer's own settings can't enable them:

```json
{
  "sandbox": {
    "enabled": true,
    "enableWeakerNestedSandbox": false,
    "enableWeakerNetworkIsolation": false,
    "allowAppleEvents": false,
    "allowNestedUserNamespaces": false,
    "network": {
      "allowAllUnixSockets": false,
      "allowLocalBinding": false
    }
  }
}
```

This doesn't close everything. Most other settings that loosen the sandbox have no managed-only lock, so engineers can still change them. Two examples are `sandbox.excludedCommands`, which runs commands outside the sandbox, and `sandbox.filesystem.allowWrite`, which lets sandboxed commands write to additional paths.